The Claude Cookbooks repository (anthropics/claude-cookbooks) is laid out in ten directories according to the project structure in its CLAUDE.md. Most of them group material by topic, while `scripts/` holds validation scripts and `.claude/` holds Claude Code commands and skills.

```
capabilities/      # Core Claude capabilities (RAG, classification, etc.)
evals/             # Model evaluation patterns and benchmarks
skills/            # Advanced skill-based notebooks
tool_use/          # Tool use and integration patterns
multimodal/        # Vision and image processing
misc/              # Batch processing, caching, utilities
third_party/       # Pinecone, Voyage, LlamaIndex integrations
extended_thinking/ # Extended reasoning patterns
scripts/           # Validation scripts
.claude/           # Claude Code commands and skills
```